If the Claude Console won't let you drop a saved test user from your Linked billing app (beta), check for pending edits on the **Settings** tab. Clear them with either **Save changes** or **Discard**, then take the address off the **Test users** list. No further save is required to finish; when the Console prompts you, the action is confirmed by clicking **Remove**.